Users of a museum audio-guide app report that one answer about a painting sounded odd. The developer wants her colleagues to see the question and Claude's reply in plain text, and her current workaround is asking visitors for screenshots.

Her workspace uses Enterprise Frontier Safeguards (EFS, in beta), where the category that fits is the Transcript: a readable copy of a prompt and response, intended for your team to read. It differs from Sealed Safety Data, which holds prompts, responses, and model reasoning encrypted in Anthropic's format, and from Safety Correspondence, which never includes prompts and responses.

Transcripts can go into customer-owned storage, a bucket in your own cloud account. On Claude Platform, using your own bucket for Transcripts is optional. On Claude Platform on AWS and on Claude Models on Google Cloud (Anthropic managed), EFS requires it.